**Q: I come from accounting, not IT. What does "ITGC" stand for, and what falls under it?**

ITGC stands for IT general control. The audit-support skill in Anthropic's finance plugin, which supports SOX 404 compliance, describes ITGCs as controls over the IT environment that support the reliable functioning of application controls and automated processes. It sorts them into three groups. Access controls concern user access to systems, such as requiring approval for new access requests. Change management concerns how system changes are approved, tested and validated. IT operations concerns matters such as batch job monitoring, backup and recovery, and incident management.